**Q: My demo needs a few environment variables. I figure the playground repo wants a `.env.example` and not my actual `.env`. Have I got that right?**

You have. According to the pre-flight checklist for anthropics/claude-code-playground, found at `_template/PREFLIGHT.md`, required environment variables are documented in a `.env.example` and never in a real `.env`. That requirement belongs to a broader one: the entry must run from a clean checkout, meaning a fresh copy of the repository, by following its README with placeholder configuration only. To confirm this before opening a pull request, start from a clean checkout and follow the README's steps as written. If the entry works only because of a file or setting left on your own machine, the item isn't yet a clear yes.